**How recent is Claude Opus 5.5's knowledge?**

*Claude Opus 5.5 shipped in September 2026, so I figure it knows about things up to then. Right?*

The release date and the cutoff dates are different things. Claude Opus 5.5 was released on September 22, 2026, but its reliable knowledge cutoff is June 2026, and its training data cutoff is also June 2026.

"Reliable knowledge cutoff" means the date through which a model's knowledge is most extensive and reliable. Something that happened in August 2026 falls after both cutoffs for Claude Opus 5.5. If a later date matters for your app, Claude Opus 5.6 has a reliable knowledge cutoff of October 2026.